Tomasz, a librarian testing a prototype that answers patrons' questions from local history pamphlets, prints the match scores from a search. He sees 0.95, 0.02 and a negative number, and he suspects the negative one is a bug.

The scores are cosine similarity values, which compare two embeddings (vectors of numbers representing text) by the cosine of the angle between them. Claude Academy's "Building with the Claude API" course explains the scale in its lesson on retrieval-augmented generation (RAG):

- Results range from -1 to 1.
- Values close to 1 mean high similarity.
- Values close to -1 mean very different.
- 0 means the vectors are perpendicular, with no relationship.

A negative score is therefore within the normal range. The 0.02 passage is close to unrelated, and the 0.95 passage is the strong match that Tomasz would include in the prompt sent to Claude.